Four fields come with `workflow_run.created` in Claude Managed Agents (beta): `workflow_run_id`, `name`, `description` and `phases`, the last holding the phases declared for the run. The ID is `workflowRunId` in Java, `workflowRunID` in PHP and `WorkflowRunID` in C# and Go. This event appears on the session's stream when the session's agent has dynamic workflows turned on, and it announces a newly created workflow run. A status event follows it, though after an interrupt one might not.